**Does `verdicts` replace the overall determination?**

*If I rule on each flagged message in a Safety Case individually, can I skip the top-level field?*

No. In the Safety Cases API (beta), the case-wide `determination` is always required, and `verdicts` is an optional addition that judges messages separately. Every entry has an `item_id`, a `determination`, and a `policy_category`. That last field is a category or `null`, and it is always `null` when the entry says `no_violation`. In the Python SDK:

```python
import os
import anthropic

client = anthropic.Anthropic(api_key=os.environ["ANTHROPIC_ADMIN_KEY"])

case = client.beta.compliance.review.cases.respond(
    "rvc_01Hq3Zt8KpWv5NcR2yLbXs7D",
    determination="no_violation",
    verdicts=[
        {
            "item_id": "msg_01XFDUDYJgAACzvnptvVoYEL",
            "determination": "no_violation",
            "policy_category": None,
        }
    ],
)
```

Python's `None` stands for `null`. This response closes the Safety Case and can't be revised.